A veterinary practice owner uses QuickBooks Payroll and is surprised that his payroll check ended with a sheet to type in rather than a run waiting in the software. Nothing went wrong. In the plan-payroll skill of Anthropic's Small Business plugin, the QuickBooks Payroll connector holds the reads and no run-staging write, so the outcome is a validated run sheet that the owner keys in. The skill describes this as "what the connector holds today, not a lesser path."

Two other cases end the same way. With neither Gusto nor QuickBooks Payroll connected, the deliverable is a validated run sheet for manual entry. When Gusto reports blockers, the owner also gets the run sheet, which inherits the blocker list from the payroll-prep skill. The skill calls manual entry "a complete outcome, not a degraded one."